**Hi! Still learning the vocabulary. When does a Claude API call count as "async tools," and does it work with every tool?**

Any one of three things puts a Messages API request in that category: the wait tool, a running result, or a late result. A running result is a `tool_result` that sets `status: "running"`. A late result is one that follows an earlier result of the same call.

It doesn't work with every tool. Both kinds of result are accepted only when the call's tool is a custom tool that the request defines. For any other tool, the API answers with a 400 `invalid_request_error`.